**I'm building a dashboard from Claude API usage data. Which field counts the cache writes that the API makes by itself after a code execution call?**

Read `cache_creation.ephemeral_5m_input_tokens` in the response's `usage` object. On requests with at least one `cache_control` marker, the API automatically places a cache breakpoint on the result of a server tool, such as code execution, web search or web fetch, before the next iteration of the agentic loop. That breakpoint always has the default 5-minute TTL (time to live), so its writes are reported in the 5-minute field.

Keep this in mind when you set up alerts. Five-minute writes can appear even when every `cache_control` marker that your application sets uses a 1-hour TTL, and the automatic breakpoint accounts for them.